**Quick two-parter on Inference hooks: can I hardcode the header names in lowercase, and is `webhook-id` the same thing as `request_id`?**

On the first point, not safely. Anthropic does send `webhook-id`, `webhook-timestamp` and `webhook-signature` in lowercase, but a proxy in front of your AI security server is free to re-case them, so the lookup has to ignore case. In Python, normalize the `headers` dictionary first:

```python
lowercased = {name.lower(): value for name, value in headers.items()}
message_id = lowercased["webhook-id"]
```

On the second, yes. The `webhook-id` value is unique to the delivery and equals the `request_id` in the request body. Treat it as your idempotency key. Inference hooks are limited to Claude Enterprise organizations.